**We still run Claude Opus 4.5 and Claude Haiku 4.5. Do they think between tool calls like the newer models?**

They can, under narrower conditions. Claude Opus 4.5 (`claude-opus-4-5-20251101`) and Claude Haiku 4.5 (`claude-haiku-4-5-20251001`) support interleaved thinking, which is reasoning between tool calls, only when two things are combined: extended thinking, which is deprecated, and the beta. The beta header is `interleaved-thinking-2025-05-14`.

That differs from the usual Messages API route, where interleaving is on by default as part of adaptive thinking. The restriction on these two models holds on every platform where interleaved thinking is offered: the Claude API, Amazon Bedrock, Claude Platform on AWS, Claude Models on Google Cloud, and Microsoft Foundry.